**Q: Which variable turns on Microsoft Entra ID sign-in for Claude Code with Microsoft Foundry? I'd rather not keep an API key around.**

You select Microsoft Entra ID by leaving two variables unset: `ANTHROPIC_FOUNDRY_API_KEY` and `ANTHROPIC_FOUNDRY_AUTH_TOKEN`. With neither one present, Claude Code gets its tokens through the Azure SDK default credential chain, so there is no API key to store. The chain supports a variety of methods for authenticating both local and remote workloads. On a local machine, sign in with the Azure CLI:

```bash
az login
```

Your identity needs the appropriate Azure RBAC (role-based access control) roles, and the Foundry integration itself is still enabled with `CLAUDE_CODE_USE_FOUNDRY=1`.